**Why a user's chosen model changed after an administrator's edit**

Users of a third-party (3P) Claude Desktop deployment may find their model selection overwritten, along with that of scheduled tasks set to Default model. They are free to choose again, and any model selected for a project or a Code folder survives. The overwrite is narrower for an upgrade within one model family, touching only people's picks from that family. Since v20.12914.0 of 2026-12-31, the trigger has been an administrator moving a different model to the top of `inferenceModels`.